# Reference: who handles a problem with a Claude Duet purchase paid with Link

Claude Duet, a research preview for Pro and Max plans in the US, can pay for approved purchases with Link, Stripe's digital wallet, using a US payment method. Three parties take part in such a purchase, and each one handles its own kind of problem.

| Problem | Contact |
|---|---|
| Order status, delivery, or cancellation | The store |
| Returns and product refunds | The store |
| Damaged or incorrect products | The store |
| Link account, approval, or payment-method problems | Link Support |
| Duplicate or incorrect payment amounts | Link Support |
| An unrecognized Link payment | Link Support |
| An authorization that remains pending after a failed purchase | Link Support |
| Claude Duet selected a different product, store, quantity, or option than requested | Anthropic's Support team |
| Claude Duet itself did not work correctly | Anthropic's Support team |

The last two problems can also be reported in the conversation. A user can tell Claude Duet what happened directly in the chat, and Claude Duet will pass the report to the team.

A purchase that the user doesn't recognize calls for three actions. The user should deny any approval requests that are still pending, disconnect Link from Claude Duet, and contact Link Support promptly.

Link Support: https://support.link.com/topics/link-agent-wallet

Anthropic's Support team: https://support.claude.com/en/articles/9015913-how-to-get-support